**Q: Do I have to include a `networkPolicy` block when our Claude Enterprise MCP tunnel sits behind a forward proxy? If I do, what goes under `anthropic`?**

The block is optional. Omit `networkPolicy` from the Helm `values.yaml` unless you use the chart's egress policy, which you switch on with `networkPolicy.egress.enabled: true`.

With the policy on and a forward proxy in your network, the `anthropic` key takes the forward proxy's port and IP ranges, because connections to Anthropic pass through that proxy:

```yaml
networkPolicy:
  egress:
    enabled: true
    anthropic: {port: 3128, cidrs: [10.20.0.15/32]}
```

Here, 3128 is the forward proxy's port and `10.20.0.15/32` is its address range, so substitute your own. Under the same policy, also list your MCP servers in `networkPolicy.egress.mcpServers`.